**The work a coordinator keeps**

Delegation in a Claude Managed Agents multiagent session (beta) moves sub-tasks into separate threads, each with a fresh context window, and returns only their reports. Some work stays with the coordinator, or lead, in both research and engineering setups.

In the two-tier research pattern, a cheaper worker does the searching, reading and extracting. Planning, verification and the final synthesis are not handed to it. The lead's configuration supports this division. Since the lead checks sources on its own, its toolset turns on the web tools explicitly (Python):

```python
tools=[{"type": "agent_toolset_20260401",
        "default_config": {"permission_policy": {"type": "auto"}},
        "configs": [{"name": n, "enabled": True} for n in ("web_fetch", "web_search")]}]
```

Occasionally a large piece of analysis is too demanding for the worker yet still worth separating. The lead then spawns a copy of itself, and its `system` prompt limits this to a sub-analysis that needs its full capability. Both options are declared under `subagents` inside `multiagent={"type": "multiagent_20261001", ...}`, with inline agents turned off:

```python
"subagents": {"type": "enabled",
              "predefined_agents": [worker.id, {"type": "self"}],
              "inline_agents": {"type": "disabled"}}
```

Here `worker.id` is the ID of the previously created worker agent, and `{"type": "self"}` stands for the lead's copy.

An engineering lead draws a similar boundary around different work. It writes the code change itself, sends it to read-only reviewer threads, and gives a test writer a self-contained brief. When the reports arrive, the lead removes duplicate findings and checks each remaining one against the code. The fix and the summary are also its own.